**Q: I've designed plenty of backends, and boxes-and-arrows overviews don't tell me much. Once the system-design skill in Anthropic's Engineering plugin has the overall picture, which details does it get into?**

Those details belong to step three of its framework, Deep Dive, which follows High-Level Design. Five topics are listed:

- Data model design
- API endpoint design, with REST, GraphQL and gRPC named as the styles
- Caching strategy
- Queue/event design
- Error handling and retry logic

Load estimation, scaling and failover are not in this list, because the skill puts them in the next step, Scale and Reliability. The skill's file is engineering/skills/system-design/SKILL.md in Anthropic's anthropics/knowledge-work-plugins repository on GitHub.